Back from a week away, a magazine's managing editor wonders what her writers have assigned to Claude or tagged it in while she was gone. She wants to see the queue and decide on priorities herself, with nothing picked up or altered yet.

The newsroom shares an ActVox workspace, and the ActVox plugin for Claude includes a slash command for this view:

```
/actvox-inbox
```

It lists the ActVox tasks and @mentions that are waiting for the agent, which in this case is Claude working through the plugin. The command leaves every task and mention as it is, so running it only shows the editor what is pending. When she has chosen a specific item from the list, the plugin's `actvox-worker` is the part that works one assignment or @mention named by the user.